Cross-Origin Isolation is the method that the Zoom plugin in Anthropic's knowledge-work-plugins repository recommends for enabling SharedArrayBuffer, the JavaScript shared-memory API, in the Zoom Meeting SDK for Web. The server adds two headers to all of its responses:

```
Cross-Origin-Opener-Policy: same-origin
Cross-Origin-Embedder-Policy: require-corp
```

The plugin's reference describes this as the industry standard that works across all browsers. Its drawback is that it may break third-party iframes or content without CORS headers.